# How to Write an evals.json File for skill-creator

The skill-creator plugin, in Anthropic's anthropics/claude-plugins-official repository, reads a skill's evals from a file named `evals.json`.

1. Create the file at `evals/evals.json` within the skill directory.
2. Set `skill_name` so that it matches the name in the skill's frontmatter. The only other top-level field is the `evals` array.
3. Give every entry in `evals` a unique integer `id`.
4. Put the task to execute in `prompt`.
5. Describe success in human-readable terms in `expected_output`.
6. If the task needs input files, list their paths in `files`, relative to the skill root. This field is optional.
7. Write `expectations` as a list of verifiable statements.

```json
{
  "skill_name": "example-skill",
  "evals": [
    {
      "id": 1,
      "prompt": "User's example prompt",
      "expected_output": "Description of expected result",
      "files": ["evals/files/sample1.pdf"],
      "expectations": [
        "The output includes X",
        "The skill used script Y"
      ]
    }
  ]
}
```

After grading, look for `eval_feedback` in `grading.json`, the grader agent's output file. That field carries suggestions for improving the evals themselves rather than the skill. It is optional and appears only when the grader identifies issues worth raising. When present, it holds `suggestions`, each pairing an `assertion` with a `reason`, plus an `overall` comment.

The schema's sample feedback shows a weakness to watch for when writing step 7. It flags the assertion "The output includes the name 'John Smith'" for this reason: "A hallucinated document that mentions the name would also pass". Its overall comment reads "Assertions check presence but not correctness."